Full coverage by a new set of Tres Finance ERP rules shows up as `no_account_matched` = 0 in a presync report, the export that displays how rules map transactions to accounts. The same report should show clearing accounts netting near zero, no accounts that were not expected, and only edge-case transactions landing on the default rule. Claude suggests the export by asking, "Rules are applied. Want me to export a fresh presync report to validate the journal looks correct?" This optional but recommended check is Step 7.5 of `tres-erp-rule-suggestions` in the TRES Finance plugin for Claude Code.